The head of a travel agency's booking team wants a Monday dashboard of call activity for everyone on the company's Zoom Phone account. His analyst's prototype shows the analyst's own calls and nobody else's.

Zoom's classic OAuth scope `phone_call_log:read:admin` fits the company-wide view. In the Zoom plugin's classic scopes reference (oauth skill, `partner-built/zoom-plugin` in `anthropics/knowledge-work-plugins`), it is described as "View all users' call history information." Seven APIs are associated with it: Get account's call history, Get account's call logs, Get call history, Get call history detail, Get call log details, Get call element and Get user's call logs. The two account-level APIs are absent from the list for `phone_call_log:read`, which covers the user's own history. The analyst should therefore request `phone_call_log:read:admin` for the dashboard app.